**A newer Claude model is out. For my Managed Agents agent, do I need to retune `max_tokens` and `thinking` the way I would in a Messages API loop?**

You don't. Claude Managed Agents (beta) manages `max_tokens`, `thinking` and the conversation history itself, so none of them change when you adopt a new model. What you update is `model` (`Model` in C# and Go) on the agent definition. The new value applies to the next session you create, although certain cases keep the old model. Before updating, retrieve the agent and note the other settings held in `model`, such as `effort`, because an update to a new model replaces the whole value and resets anything you omit.